**Which tool calls create work for a Rust Managed Agents client?**

How much a client does for a tool call in Claude Managed Agents (beta) depends on the kind of tool. For two kinds, the client's only duty is to allow or deny a call that paused with `evaluated_permission` of `Ask`; the Rust SDK streams these as `AgentToolUse` and `AgentMcpToolUse`. For the third kind, your own code performs the work and returns the output through `BetaManagedAgentsEventParams::user_custom_tool_result`. Those are custom tools, and their calls arrive as `AgentCustomToolUse`.